A partner at a law firm is staffing an acquisition and faces weeks of document review on the target company. He asks whether there is an AI product made for legal work specifically. Harvey, which appears in the Powered by Claude directory of businesses that use Claude, describes itself as domain-specific AI for legal and professional services. Its listing names four kinds of workflow that it streamlines: contract analysis, due diligence, compliance and litigation. The partner's review of the target company is due diligence, one of those four. According to the listing, global law firms and Fortune 500 enterprises use Harvey to drive efficiency, value and faster, smarter decision-making across their operations. The directory tags Harvey as Communications and Business intelligence.